**Q: After Claude figures out how to export a TRES report the skill didn't know about, does that knowledge get kept anywhere?**

The tres-report-create skill in the TRES Finance plugin for Claude Code tells Claude to keep it in two ways once the new report triggers cleanly to `DONE`. For the short term, Claude is to save the recipe with the MCP `memory` tool: the trigger query, the `exportFormat`, the variable types that worked and any required filters. As the durable record, Claude is to propose a new row for the skill's tables, giving the report name, `exportFormat`, trigger query and required params, and show it to the user so the skill stays current.